Thinking on Claude Mythos 5.2 is listed as "Adaptive (always on)": the model decides how much to think, and the effort parameter steers that decision. On the Claude API, effort defaults to `high` for Mythos 5.2, just as it does for Claude Fable 5.2. Three other models in the lineup start lower, with Claude Opus 5.6, Claude Sonnet 5.6 and Claude Haiku 5.5 each defaulting to `medium`. Mythos 5.2 is limited to verified organizations.